**We already have Zero Data Retention on Claude Platform on AWS. Can we enable HIPAA readiness on the same organization?**

Not on that organization. Enabling HIPAA readiness in the Claude Console for Claude Platform on AWS requires an organization that has no Zero Data Retention (ZDR) arrangement. When your organization has ZDR, the route is to set up a second, separate organization, and it has to live in a different AWS account.

The second organization must meet the private offer requirement on its own: it needs an active private offer for Claude Platform on AWS too. After that offer is accepted, the **HIPAA compliance** card can take a day or longer to appear, and you need the Admin role to enable the setting.